# Troubleshooting: An Organization Change Is Missing from a Filtered Compliance API Query

**Symptom.** A request to the Compliance API activity feed, `GET /v1/compliance/activities`, uses `activity_types[]` and does not show a change you expected. First confirm that you paged until `has_more` was `false`, since short pages are possible. Then check whether the filter names the right type.

**A parent-organization admin role was taken away.** The value `parent_organization_member_updated` covers a role that was granted or changed. Removal of that role from a user is `parent_organization_member_removed`.

**An organization joined or left a parent.** Use `parent_organization_child_attached` and `parent_organization_child_detached`. The type `parent_organization_settings_updated` is for updates to the parent organization's settings.

**An organization approved Centralized Management.** A change in an organization's approval of its parent's setup, or a reminder sent to its administrators to approve, is `parent_organization_centralized_management_organization_updated`. The similarly named `parent_organization_centralized_management_setup_updated` concerns the parent's setup: it was started, abandoned or completed, its proposed administrators changed, or its remaining organizations were force approved. Enrollment has two further types, `parent_organization_centralized_management_enrolled` and `parent_organization_centralized_management_unenrolled`.

**A project or skill was shared with someone who has not joined yet.** When the email address does not yet belong to an organization member, the share is pending and is recorded as `pending_share_created`. If it is revoked before the invitee joins the organization, the entry is `pending_share_revoked`.

```http
GET /v1/compliance/activities?activity_types[]=pending_share_created&activity_types[]=pending_share_revoked
```